**Q: My LlamaIndex query engine works on its own. Do I need a different agent class to let Claude use it as a tool?**

No. Wrap the engine in `QueryEngineTool`, give it a name and description through `ToolMetadata`, and use the same `ReActAgent.from_tools` call that function tools use. This Python is adapted from the Claude Cookbook's LlamaIndex ReAct agent tutorial (March 2024), where `lyft_engine` is a query engine over Lyft's 2021 10-K and `llm` is Claude Opus 5.5:

```python
from llama_index.core.agent import ReActAgent
from llama_index.core.tools import QueryEngineTool, ToolMetadata

query_engine_tools = [
    QueryEngineTool(
        query_engine=lyft_engine,
        metadata=ToolMetadata(
            name="lyft_10k",
            description=(
                "Provides information about Lyft financials for year 2021. "
                "Use a detailed plain text question as input to the tool."
            ),
        ),
    ),
]

agent = ReActAgent.from_tools(query_engine_tools, llm=llm, verbose=True)
```

The tutorial's list also holds a matching `uber_10k` tool.